# Walkthrough: three obstacles to a coding agent's first session on a self-hosted server

Suppose a developer has a newly installed self-hosted Claude Managed Agents server and wants an agent that works on a Git repository, calls an MCP server, and uses an `environment_variable` credential.

**The agent won't save.** Its definition names an MCP server, and the server refuses such an agent until MCP servers are set up. Naming a web tool and leaving it on would be refused the same way until web tools are set up. An agent with the default toolset is a different case: it runs without web tools, and nothing reports the gap.

**The credential and the session can't be created.** Environment variable credentials and Git repositories are both off after installation. Until the first is set up, no `environment_variable` credential can be created. Until the second is set up, a session that includes a `github_repository` resource can't be created. The developer could have avoided these stops by setting up every feature that the application uses before creating its agents.

**The session begins and then goes still.** The developer's first attempt at an environment, a cloud one, returned a `400` error, so they created a `self_hosted` environment, which is the correct type for this server. They hadn't deployed a worker for it yet. The server started the session anyway, and it stalled without any error at the first call that needed a worker. The remedy is to deploy workers and keep one polling each environment.

Of the three obstacles, only the last gave no error. The earlier ones were refusals at the moment of creation.